**Q: A colleague told me official MCP extensions have to wait in the core maintainers' review queue, which takes forever. True?**

Not under SEP-2133, the Model Context Protocol extensions proposal created 2025-01-21. It delegates the review of official extensions (optional additions to the specification, maintained by MCP maintainers) and does not require core maintainer review for them. Your colleague is right about the delay: the SEP describes core maintainer review as a long process that often runs for months. Delegation exists so that extensions can evolve autonomously without that bottleneck, and a new version of an extension MAY be published without review by the core maintainers.

SEP-2133 records the design as accepted, so consult the current MCP specification and changelog for later changes.